**Our tests mostly need live API credentials, so I can't run them locally. What offline checks are worth doing after upgrading the `anthropic` Python SDK from 0.x to 1.x?**

Two static checks apply. First, compile everything you touched, replacing `<scope>` with the upgraded directory or files. This must pass:

```bash
python -m compileall -q <scope>
```

Second, run the type checker if the project has one configured, such as `pyright` or `mypy`, with 1.x installed. It is the more revealing check, because nearly every call site missed during the upgrade is a type error on 1.x. "Nearly" leaves a small gap, so also search the code again for old patterns, and run the test suite whenever it can run without credentials.